An iOS app that shows a campaign URL in a WKWebView has work to do from first setup to final cleanup. One seven-step sequence for that work runs as follows: configuration first, then user scripts, message handler registration, presenting the webview, callback processing, navigation routing and, at teardown, handler removal. This sequence is the WKWebView lifecycle on an iOS concept page in the virtual-agent skill of the Zoom plugin for Claude, which is partner-built and kept in Anthropic's knowledge-work-plugins repository on GitHub.